**Table formatting in the S&P Global equity research tear sheet**

The Financial Summary table of the S&P Global equity research tear sheet is set in 8pt text (size: 16) with a row height of 240 DXA, the unit the skill uses for row height. That is the tightest spacing of any template in the tear-sheet skill. Valuation Snapshot and Consensus Estimates use 8.5pt text and occupy the visual center of the page, because analysts scan them first.